Progressive disclosure, as recommended by the create-cowork-plugin skill in Anthropic's knowledge-work-plugins repository, is a way of splitting the content of a plugin's skill across three places. Core knowledge goes in `SKILL.md`, the skill's main file. Detailed reference material goes in `references/`, and working examples go in `examples/`. The same skill's implementation guidelines add that the body of `SKILL.md` should stay lean, under 3,000 words, with the detailed content kept in `references/`.